# Worked Example: Documenting a Deployment Command in Claude Code

Suppose a Claude Code slash command file contains only its prompt:

```markdown
Deploy $1 to $2 using version $3...
```

This file already works, because YAML frontmatter, the metadata block between `---` lines at the start of a command file, is optional, as is every field in it. The prompt uses three positional arguments, `$1`, `$2` and `$3`, but nothing tells a user what they mean. Two fields address that.

**Add a description.** The plugin-dev plugin's frontmatter reference advises keeping `description` under 60 characters, opening with a verb such as Review, Deploy or Generate, being specific, and dropping redundant words like "command" or "slash command". "Deploy to environment" starts with a verb and is well under the limit.

**Add an argument hint.** The `argument-hint` field is an optional string with no default. It documents expected arguments for users and autocomplete, in the form `[arg1] [arg2] [optional-arg]`. The reference advises wrapping each argument in square brackets, choosing descriptive names instead of `arg1` or `arg2`, and matching the order of the positional arguments in the prompt.

```markdown
---
description: Deploy to environment
argument-hint: [app-name] [environment] [version]
---

Deploy $1 to $2 using version $3...
```

Here `[app-name]` lines up with `$1`, `[environment]` with `$2` and `[version]` with `$3`. If one of the arguments were optional, the reference says to indicate that in the description, and to keep the hint itself concise but clear.